**Q: I saw the title "Evals for taste: Hill-climbing a slide-generation agent" mentioned somewhere. Is that one of the Code w/ Claude talks, or a separate paper?**

It is a session of Code w/ Claude 2026, and claude.com lists it among the Code w/ Claude session pages. As the title says, the subject is evals, meaning evaluations of an AI system's output, applied to an agent that generates slides. The session's description reports that a rubric-driven, replayable eval system was built from real user projects. It also reports that the system later grew into a development flywheel powered by real user dissatisfaction signals. The full title to look for is "Evals for taste: Hill-climbing a slide-generation agent".